# How to publish an MCP server to the MCP Registry on every version tag

This procedure makes GitHub Actions publish a Model Context Protocol (MCP) server to the MCP Registry, which is currently in preview, whenever you push a release tag.

**1. Add the workflow file.** In the server project directory, create `.github/workflows/publish-mcp.yml`.

**2. Set the trigger, runner and permissions.** The job runs on `ubuntu-latest` and starts when a tag matching `v*`, such as `v1.0.0`, is pushed. OIDC (OpenID Connect) is the recommended way to authenticate, and it requires `id-token: write`.

```yaml
name: Publish to MCP Registry

on:
  push:
    tags: ["v*"]

jobs:
  publish:
    runs-on: ubuntu-latest
    permissions:
      id-token: write
      contents: read
```

**3. Release the underlying package first.** For an npm-based local server, these steps come before anything that touches the registry:

```yaml
    steps:
      - uses: actions/checkout@v5
      - uses: actions/setup-node@v5
        with:
          node-version: "lts/*"
      - run: npm ci
      - run: npm run test --if-present
      - run: npm run build --if-present
      - run: npm publish
        env:
          NODE_AUTH_TOKEN: ${{ secrets.NPM_TOKEN }}
```

**4. Install `mcp-publisher`.** This is the command-line tool that logs in to the registry and publishes to it. Download a pinned release, verify its Sigstore bundle with cosign, and extract the binary only afterwards.

**5. Log in and publish.** Two commands close the job, in this order:

```yaml
      - name: Authenticate to MCP Registry
        run: ./mcp-publisher login github-oidc

      - name: Publish server to MCP Registry
        run: ./mcp-publisher publish
```